**Decision guide: which loop of the 4D Framework fits your question?**

Teachers who use the 4D Framework for AI Fluency, as taught in Claude Academy's AI Fluency for K-12 Educators course, can place a question about AI by first asking what level it sits at. The framework arranges its four competencies into two loops, and each loop serves a different level.

**Are you deciding when to use AI at all?** That is a higher-level decision, and the Delegation-Diligence loop guides it. If the open question is how to split a job between people and AI, you are practicing Delegation, which means determining which work belongs to humans and which to AI. A teacher wondering whether AI should draft a set of practice questions, or whether she should write them herself, is facing this choice.

**Are you already working with AI and want the exchange to go well?** Day-to-day interactions fall under the Description-Discernment loop, and existing teaching skills carry over directly to both of its competencies.

- When the difficulty is getting your request across, the competency is Description. Draw on lesson planning, because both call for defining outputs, steps and success criteria.
- When the difficulty is judging what came back, the competency is Discernment. Draw on the way you evaluate student work and curriculum materials, which is a very similar skill.

For the practice questions above, the order runs as follows. The teacher settles in the Delegation-Diligence loop that AI will write a first draft. She then moves to the Description-Discernment loop, where she states what the questions should cover and assesses the draft as she would any curriculum material.